Suppose a script is three pages into a Claude Enterprise Analytics API cost report filtered to `products[]=chat`, and the analyst decides to add `products[]=claude_code`. Sending the wider filter together with the cursor from page three fails with status 400. Edits to `group_by[]`, `order_by`, the dates, or any other filter fail the same way. The script has to begin at page one with no cursor, because pagination cursors on the cost and usage endpoints are bound to the query that produced them.